**Where the estate-and-tax-brief skill finds account titling**

The estate-and-tax-brief skill in Anthropic's Claude for Financial Advisors plugin checks whether a household's accounts are set up the way its estate plan intends. Step 4, headed "The Accounts — What They Actually Show", gathers the present-day facts: each account's titling (how it is registered) and its beneficiaries. An actual value is one that a system returned or the advisor supplied. The skill forbids inferring it from the account type, the account's name, the plan's intent or another account.

Three kinds of system contribute.

The custodian, for example Schwab, reports each account's registration as individual, joint, IRA/Roth or trust, and for a trust, which one. It also gives the owners and their roles, plus the named beneficiaries on file where it reports them. A custodian knows accounts, not households, so the skill tells Claude to find the household's accounts first, in the way this rule file describes:

```
${CLAUDE_PLUGIN_ROOT}/partials/rules/account-only-systems.md
```

The portfolio platform, for example Orion Connect or Addepar, sees more than any single custodian shows. It offers consolidated titling across held-away and multi-custodian accounts.

The alts platform, for example CAIS or iCapital, covers titling and beneficiaries on alternative investment positions. The skill warns that these positions are often held in a different entity or trust than the liquid book, so Claude should not assume that the two match. An alts position may also carry no account number. The skill links such a position to a custodian account by looking for the same fund among the custodian's positions and the same owners.